Iterative visual analysis is the way of working in which Claude Fable 5.1 performs best on complex visual inputs such as dense charts. The model analyzes the image, crops into a region, visually verifies what it found there, and repeats those steps. It needs tools to do this. Running as an agent with a container that holds the raw images or videos and basic image-processing libraries gives the full benefit, and an image-cropping tool alone also helps.